**Review checklist: a commerce-agents agent with zero cache reads**

Zero cache reads is one of the situations in which the commerce-prompt-caching skill should load. The skill ships in the commerce-builder Claude Code plugin of anthropics/commerce-agents, and it also applies when writing or reviewing prompt assembly or when a turn's cost or latency is questioned. It covers the static and per-request split, the fixed tool list, the rolling conversation breakpoint, the config fields that are prompt bytes, and verification.

- **Are all three breakpoints present?** From `commerce_common/prompt_assembly.py`, `with_tool_cache_control(tools)` marks the last tool, `build_system_blocks(static)` marks the static system text, and `build_request_messages(messages, rolling_breakpoint=...)` marks the newest persisted message. Per-request material stays out of `system`.
- **Is the rolling marker switched off?** `rolling_conversation_cache` disables it for debugging.
- **Is this a session's first call?** With no assistant message yet, the marker is omitted on purpose. A one-shot session would pay the write and get no read, and the second call's marker covers the same messages.
- **Is the model earlier than 5.5?** On such a model the context text travels as a second system block behind the static block's mark, so the conversation reads from cache only until that text changes. See "Earlier models" in `docs/deployment.md` for other differences.
- **Which runtime is it?** Agent SDK runtimes send the same static text plus `SKILL_TOOL_ADAPTER` and the same contracts, and the SDK does the caching. Hosted manifests store the text as `system.md`, which `scripts/check.py` compares with the builder.
- **Is tool-result clearing set low?** `clear_tool_results_above_tokens` in `commerce_common/config.py` (beta, default 0) has the API clear the oldest tool results server-side past that many input tokens, leaving stored history and thinking blocks intact. Each clearing re-reads the later messages uncached, so the skill advises a trigger near the API's 100,000 default.